**Q: What usually goes inside the payload of a Zoom Meeting SDK signature?**

The Meeting SDK Signature Playbook in the partner-built Zoom plugin for Claude describes a common pattern with these fields:

- `sdkKey`
- `mn`, the meeting number
- `role`
- `iat`, `exp` and `tokenExp`

The playbook introduces them as fields you will "typically see", under a heading that calls them required payload fields in a common pattern. Its rules constrain several of them: the meeting number must be digits only, `role` is `0` to join as attendee or `1` to start as host, and `iat` and `exp` should be kept reasonable with clock skew in mind.